**Q: Video doesn't match my window's shape. What are my crop and black-bar choices in the Zoom Video SDK for Windows?**

A: The Canvas API, in which the SDK renders video directly to your window, takes an aspect option as the second argument of `subscribeWithView(hwnd, aspect, resolution)`. The Zoom plugin's video-sdk/windows skill lists four values:

- `ZoomVideoSDKVideoAspect_Original` uses letterboxing or pillarboxing and does not crop.
- `ZoomVideoSDKVideoAspect_FullFilled` fills the window and may crop the edges.
- `ZoomVideoSDKVideoAspect_PanAndScan` applies a smart crop to fill the window.
- `ZoomVideoSDKVideoAspect_LetterBox` shows the full video with black bars.

`Original` and `LetterBox` keep the whole picture, while `FullFilled` and `PanAndScan` fill the window.